A missing `managed-settings.json` file does not prove that a machine has no administrator policy files for Claude Code. Other files in the same directory tree can also supply Claude Code managed settings, so an administrator preparing to add a key for Claude Desktop on third-party (3P) looks one level further. The files that count are those inside a folder named `managed-settings.d`, located in the directory where `managed-settings.json` belongs, such as `/etc/claude-code/` on Linux.